The `@` prefix in the `--message` content of `ant messages count-tokens` references a file by its path, so that the file is what gets counted in Claude tokens. A content value of `"@./CLAUDE.md"` points to `CLAUDE.md` in the current directory. Appending `--transform input_tokens -r` selects `input_tokens`, the response field that holds the count. The `--model` value should be the model ID used for inference.

```sh
ant messages count-tokens --model claude-opus-5-6 \
  --message '{role: user, content: "@./CLAUDE.md"}' \
  --transform input_tokens -r
```